# Four `test`-Based Checks in Claude Code Plugin Commands, Compared

Four validation patterns in the plugin-dev plugin's command-development reference (`plugin-features-reference.md` in anthropics/claude-plugins-official) rely on the shell's `test` command, run through the `` !`...` `` bash syntax of a slash command file. They differ in what they inspect and in what the command does next.

| Pattern | Inspects | Follow-up |
|---|---|---|
| Required arguments | Positional arguments `$1` and `$2` | Deploy, or give an error with a usage line |
| File existence | The file passed as `$1` | Process `@$1`, or explain the expected location, required format and how to create it |
| Plugin resources | Paths inside the plugin | Proceed only if all pass, else report missing components and installation steps |
| Output | Results of a build | Report build status and any validation failures |

The first two examine what the user supplied:

```markdown
Validate inputs: !`test -n "$1" -a -n "$2" && echo "OK" || echo "MISSING"`
Check file: !`test -f $1 && echo "EXISTS" || echo "MISSING"`
```

The arguments example continues with a `$IF($1 AND $2, ..., ERROR: ...)` block whose message ends in `Usage: /deploy [env] [version]`.

Resource validation looks at the plugin itself through `${CLAUDE_PLUGIN_ROOT}`, which resolves to the plugin directory's absolute path. Its frontmatter sets `allowed-tools: Bash(test:*)`, and three flags cover a config file, a directory and an executable:

```markdown
- Config exists: !`test -f ${CLAUDE_PLUGIN_ROOT}/config.json && echo "✓" || echo "✗"`
- Scripts exist: !`test -d ${CLAUDE_PLUGIN_ROOT}/scripts && echo "✓" || echo "✗"`
- Tools available: !`test -x ${CLAUDE_PLUGIN_ROOT}/bin/analyze && echo "✓" || echo "✗"`
```

Output validation is the one that comes after the work, and its example uses the broader `allowed-tools: Bash(*)`. It runs `bash ${CLAUDE_PLUGIN_ROOT}/scripts/build.sh`, reads the exit code with `echo $?`, confirms the output directory with `test -d dist`, and counts files with `find dist -type f | wc -l`.